**Conversation deletion in the Microsoft 365 and Google add-ins**

Claude for Microsoft 365 (Excel, PowerPoint, Word, Outlook) and the Claude add-ins for Google Docs, Google Sheets, and Google Slides delete conversations on the client only. The Compliance API, available to Claude Enterprise organizations, does not reflect that action. These conversations are local sessions, and a local session object has no `deleted_at` field. `GET /v1/compliance/apps/sessions/local` keeps listing the session until retention removes it.